A developer runs a travel-planning assistant on the Claude Messages API. Early in a conversation it looks up flights, hotels and weather all at once, but a few turns later it asks for them one at a time, and replies slow down. She suspects the model or the tool descriptions.

The first place to look is the conversation history her code sends back. When Claude isn't making parallel tool calls as expected (several `tool_use` blocks in one assistant turn), the most common cause is incorrectly formatted tool results. A badly shaped history "teaches" Claude to avoid parallel calls. She should inspect the messages her loop builds and confirm that every `tool_result` answering one assistant turn sits in a single user message, rather than one user message per result.